**Q: Does the QC skill expect anyone to actually look at the plots, or is the filtered file enough?**

The plots are meant to be reviewed every time. In its best practices, the single-cell-rna-qc skill from Anthropic's bio-research plugin (knowledge-work-plugins repository) tells Claude to always inspect the before- and after-filtering visualizations to confirm that the filtering of the single-cell RNA-seq data makes biological sense. The skill's `scripts/qc_analysis.py` script writes three figures that serve this check: `qc_metrics_before_filtering.png`, `qc_filtering_thresholds.png` and `qc_metrics_after_filtering.png`. By default they go into the `<input_basename>_qc_results/` directory, alongside the filtered dataset `<input_basename>_filtered.h5ad`.